At 3 a.m. an alert wakes Dario, the on-call engineer. He copies the alert text, opens claude.ai/code, and starts a coding session by hand to begin the diagnosis. He wonders whether the monitoring system could do that step without him.

This is a typical use of the Claude Code routine fire endpoint, an experimental API. A routine is a saved prompt, repositories, and connectors in Claude Code on the web, and a POST to `https://api.anthropic.com/v1/claude_code/routines/{routine_id}/fire` starts a new run of it. The endpoint's typical callers are alerting systems, CI pipelines, and internal tools that need to start a Claude Code session programmatically. Dario's alerting system belongs to the first group: it sends the authenticated POST when the alert fires and receives the new session's ID and URL in return.